Tom negotiates supplier contracts as in-house counsel, and a half-finished reply reaching the other side would cost him. Out of caution, he writes sensitive answers in a text editor and pastes them into Outlook at the last moment.

Claude for Outlook lets him draft in place. The add-in never sends mail or invites, and it does not request the `Mail.Send` permission. A reply that Claude writes appears unsent in Outlook's compose form, a meeting invite appears unsent in the appointment form, and Tom is the one who clicks Send.

One exception needs his attention. Connectors are separate from the add-in's own access, and a connector such as Microsoft 365 is able to send mail, messages, or invites. If Tom uses the Microsoft 365 connector, sending mail through it requires his approval each time.